**Q: Font colors and fill colors both? How are they supposed to fit together in the datapack-builder skill?**

The datapack-builder skill in Anthropic's Investment Banking plugin treats color as two layers and sums them up this way: "Font color tells you WHAT it is. Fill color tells you WHERE it is (if used)." The font layer is mandatory and the fill layer is optional. When fills are used, the skill gives three combinations. Blue text on a light green fill marks an input cell holding user-entered data. Black text on a white background marks a formula cell holding a calculated value. Green text on a white background marks a sheet link, meaning a reference from another tab.